A support engineer named Tomas wants Claude Code to read tickets from a helpdesk service. The service has a Model Context Protocol (MCP) server, the kind of connector that gives Claude Code access to outside tools, but it exposes only an SSE (Server-Sent Events) endpoint. Tomas knows the HTTP command by heart and expects to have to learn another.

On Claude Code v2.1.265 or later, he can keep the command he knows:

```bash
claude mcp add --transport http <name> <url>
```

Claude Code tries the HTTP transport first. When the server doesn't accept it, Claude Code switches to SSE automatically. Versions before v2.1.265 lack this switch and need `--transport sse` instead.

The SSE transport is deprecated, so Tomas should use an HTTP endpoint if the helpdesk service makes one available.